**`tool_addition` / `tool_removal`: which role, what shape?**

*Claude Opus 5.6, Python. I guessed they go in a user turn.*

They belong on a system message. For the Claude API's mid-conversation tool changes (beta), append a `"role": "system"` entry to `messages[]` and put the block in its `content`. The block's `tool` field can name the tool through a `tool_reference`:

```python
{"role": "system", "content": [
    {"type": "tool_addition", "tool": {"type": "tool_reference", "name": "get_forecast"}},
]}
```

Removal has the same shape with `"type": "tool_removal"`, plus a position requirement: that system message must come directly before an assistant message or be last in `messages`. A tool added by reference must already be declared in `tools[]`.

The request needs the beta header `inline-tools-2026-09-15` or `mid-conversation-tool-changes-2026-07-01`; Bedrock Mantle and Vertex have only the second. The SDKs type these blocks on `client.beta.messages`.